**The `page` parameter of Get Cost By Dimension**

`page` is an optional string query parameter on `GET /v1/organizations/analytics/cost`, the Claude API's beta Get Cost By Dimension endpoint. It carries an opaque cursor, a token taken from the `next_page` field of an earlier response, and is how a caller retrieves the following page of cost rows. Access requires an Admin API key or an API key with the `read:analytics` scope; organizations with HIPAA readiness enabled cannot call it.

```http
GET /v1/organizations/analytics/cost?starting_at=2026-09-01T00:00:00Z&group_by[]=actor&page=<next_page>
anthropic-beta: analytics-usage-cost-2026-08-24
```